Registering a new domain, changing a DNS record, reading a build log or updating a mailbox on Hostinger are tasks that Claude can take on alongside deployments. The same goes for domain searches, DNS snapshots, online stores, email marketing contacts, subscriptions and orders. Claude gains these abilities in Claude Code from a Claude marketplace plugin named Hostinger Connector.